Kwame's company acquired a smaller firm, and its laptops already carry Claude Code managed settings tied to that firm's organization. He needs them to follow his Enterprise Admin Console as well.

The setting is `forceLoginOrgUUID`. After turning on sign-in from Claude Code, Kwame goes to **Organization settings > Organization and access** and copies the **Organization ID**, not the **Parent organization ID**. On a computer with no ID yet, the managed settings get:

```json
{
  "forceLoginOrgUUID": "xxxxxxxx-xxxx-xxxx-xxxx-xxxxxxxxxxxx"
}
```

The acquired laptops already hold another organization's ID, so he lists both: `"forceLoginOrgUUID": ["other-id", "your-id"]`.

He deploys to pilot developers' computers first. Developers should remove `ANTHROPIC_API_KEY`, `ANTHROPIC_AUTH_TOKEN`, and `apiKeyHelper` beforehand, because Claude Code doesn't start a session that has one of them on such a computer.